Call_Too_Frequently is code 8 of `ZoomVideoSDKErrors` in the Zoom Video SDK for Windows. It means an API was called too often, and the Zoom plugin's "Common Issues" guide fixes it by adding `Sleep(200)` between calls. The same table continues with No_Impl (9), meaning the feature is not implemented, and Dont_Support_Feature (10), meaning the feature is not supported and the SDK version should be checked. It ends with Unknown (100), an unknown error for which the guide advises checking the logs.